Error handling for a Claude Messages API client has to tell a key that someone turned off from a key that Anthropic can't contact. When an outage of your key management service (KMS), for instance, puts the customer-managed encryption key (CMEK) out of reach, the response is a retryable 503 error with the code `cmek_key_unreachable`. When the workspace's key has been disabled, the response is a 400 error whose code is `cmek_key_disabled`.